**Model-chosen thinking and caller-set thinking budgets in the Claude API**

One way to request thinking in the Claude API leaves the model to decide whether to think and how much; this is thinking type 'adaptive'. Another is extended thinking where the caller sets `budget_tokens`, which is thinking type 'enabled'. To learn whether a particular model accepts either one, look at the keys `adaptive` and `enabled` in the Claude Models API's `ThinkingTypes` object. Each key holds a `CapabilitySupport` object with a `supported` boolean.

```json
{
  "adaptive": { "supported": true },
  "enabled": { "supported": false }
}
```